`retrieve_base(query, db)` is the retrieval function of the basic, Level 1 pipeline in the Claude Cookbook guide to retrieval augmented generation (RAG), published July 2, 2024. The Python function asks the vector database `db` for up to 3 chunks, appends each chunk's `text` to a single context string, and returns the raw results along with that string. The context string is what Claude later receives.

```python
def retrieve_base(query, db):
    results = db.search(query, k=3)
    context = ""
    for result in results:
        chunk = result["metadata"]
        context += f"\n{chunk['text']}\n"
    return results, context
```